Existing session attachments survive `archive` on a Claude Managed Agents memory store, the public beta feature that holds text documents across sessions. A session that had the store in its `resources[]` before archiving stays attached afterward. What changes is writing: the archived store rejects new memory writes. Sessions created later cannot attach the store at all, and archiving cannot be undone.